**Worked Example: Exit Readiness with Claude and Databricks**

Consider an illustrative private equity firm that has connected Claude to its Databricks workspace. The firm keeps tables such as `portfolio_companies`, `financial_statements` and `market_comparables`. It has also written its own Unity Catalog functions, which are custom Python or SQL functions for calculations, data transformations or external API calls. The function names below belong to this example firm.

An analyst asks Claude:

> Which portfolio companies are ready for exit? Show valuation ranges and expected returns based on current market multiples.

Claude might proceed in four steps:

1. Use Genie, the Databricks interface that translates plain English into SQL, to identify companies held more than 3 years and retrieve their latest financials.
2. Call `calculate_normalized_ebitda()` for each company. It removes one-time costs and normalizes owner compensation.
3. Execute `compute_portfolio_irr()` to calculate internal rate of return (IRR) and money-on-invested-capital (MOIC) for each company.
4. Return to Genie to query market comparables, then apply sector multiples to normalized EBITDA for valuation ranges.

Steps 2 and 3 run through the Functions Server connector. Because Claude executes the firm's own functions, the firm's adjustments and proprietary metrics apply uniformly to every company and every analysis.

The sequence also shows iterative exploration, in which the results of one query inform the next. Claude can add semantic search to the same analysis as well. To validate an investment thesis, it might query historical financial performance, search past due diligence reports for similar sector investments, and apply the firm's IRR function to model expected returns.